Exploring global financial markets by talking naturally with Claude is the purpose of one plugin in the Claude marketplace on claude.com. It works by linking an account that the user holds with Webull to Claude. The plugin is named Webull, and the marketplace listing introduces it with the tagline "Your Global Multi-Asset Trading & Analysis Powerhouse".